**Q: Our finance lead needs to manage billing in Claude Enterprise. I assumed that means making him an Owner, which feels like far too much access. Is there another way?**

There is, and the Owner role isn't required. Claude Enterprise supports custom roles, its form of role-based access control (RBAC). With custom roles you can delegate a specific admin area, such as billing, user management or identity, without granting Owner. Your finance lead can be given billing, while someone in IT is given identity.

Custom roles also let an organization scope feature access by group. If you scope features this way, check that your developer groups are granted Claude Code access.